During a code review at a game studio, Dmitri notices that a teammate's script logs `response["id"]` after removing an agent session on Amazon Bedrock. The reply has two fields that look alike, and the teammate picked the shorter name.

Dmitri asks for a change. The beta Delete Session (Amazon Bedrock) endpoint of the Claude API, `DELETE /anthropic/v1/sessions/{session_id}`, returns a `BetaManagedAgentsDeletedSession` object confirming that the Managed Agents session is permanently deleted. In that object the string field `id` is deprecated, and `session_id` should be used instead. An example response shows both:

```json
{
  "id": "sesn_011CZkZAtmR3yMPDzynEDxu7",
  "session_id": "sesn_011CZkZAtmR3yMPDzynEDxu7",
  "type": "session_deleted"
}
```

The fix is one line: the script reads `session_id` to get the ID of the deleted session.